To spare a team from re-pulling numbers, one Claude Cowork workflow gives team members a live dashboard to open, where they can drill down by channel. Austin Lau, who does growth marketing at Anthropic, counts it among the workflows he runs every week in Cowork. He demos this live reporting dashboard in "How Anthropic's marketing team uses Claude Cowork", a webinar that Anthropic makes available on demand.